**The AI-native software development lifecycle at startups**

Anthropic's "The Claude Code guide for startups" (Michael Segner, August 20, 2026) describes companies that use agents throughout the software development lifecycle (SDLC), from a new hire's first day to the upkeep of tests.

Onboarding comes first. Mukund Jha, co-founder and CEO of Emergent, said that "on day one, a new hire bootstraps their entire dev setup by pointing Claude at the right markdown file." If Claude runs into something broken or out of date along the way, it updates that file.

Development follows at a fast pace. Commure CEO and founder Tanay Tandon said his engineers orchestrate fleets of agents, ship fixes to production data problems the same day they are found, and keep multiple pull requests (PRs) in flight at once. One engineer ran an initiative of about 13 tickets with Claude subagents working in parallel, each owning one ticket and its PR.

Review is automated as well. Dr. Thomas Kelly of Heidi said the company runs automated code reviews against its vetted technical and compliance frameworks, which flag critical issues and route suggested changes to the right reviewers before anything ships. Translucent founder Jack O'Hara described the "Translucent code reviewer," an agent that fans out across a change, examines it from multiple angles and synthesizes the results as a senior engineer would, only faster. Clay's Kareem Amin said Clay built an agent that handles bug triage from the first pass through suggested code changes.

The pattern was most pronounced at ClickHouse. Co-founder and CTO Alexey Milovidov reported that the database company had turned nearly every SDLC stage into an autonomous loop. Two agents, built to fix flaky tests and find missing test coverage, had become the #2 and #3 contributors to the ClickHouse repo.